Mei, a first-year graduate student, has just opened Claude for the first time and is about to drop in her notebook, her spreadsheets and a half-written manuscript to see what happens. She has not thought about what role she wants the AI to play.

AI Fluency for Scientists (beta), a Claude Academy course for life scientists, advises doing two things before giving an AI your work. First, develop a plan for how you will collaborate with it. Second, decide what data you feel comfortable sharing with it.

The part of the course called "Lay the groundwork" covers both. By the end of it, Mei will understand different approaches for collaborating with AI and will have her own rules for what she wants to share. The course requires no prior AI experience.